**Why Anthropic support can't restore a customer's key**

Customer-managed encryption keys (CMEK) divide custody. The key remains in the customer's key management service (KMS), while Claude holds a record that points to it. Much of the feature's behavior follows from this division.

Consider first the case in which nothing needs coordinating. When a customer rotates key material within the same key, the work happens in the KMS on the customer's schedule, and no action is needed in Claude. Rotation leaves nothing to undo, though the customer should keep earlier key versions enabled.

The division also limits what Anthropic can repair. Anthropic keeps no copy of the key, so once the key is deleted it can't recover the data the key protects. Two other KMS operations carry the same consequence: scheduling the key for deletion and destroying its key material. Deleting the record in Claude is a different action from deleting the key, and it can't be undone either.

Between these extremes sit disabling the key and revoking Anthropic's access. The customer can reverse both by re-enabling the key or restoring access. The reversal is incomplete in two respects, since requests that failed in the meantime aren't retried and retention periods weren't paused.

Attachment is the remaining permanent step. An attached key can't be removed or replaced, and on Claude Platform attaching it also locks the workspace's data retention setting.

A customer who wants to cut off access for a while should therefore disable the key or revoke access. Scheduling deletion is the wrong tool for a temporary pause.